**When a plugin vanishes for its owner and everyone it was shared with**

A Claude Enterprise member can lose their own plugin at the same moment that its shares with others are withdrawn. An organization-owned plugin can likewise disappear together with the installation settings that governed who could use it. In both cases no read finds the plugin afterward, and serving to members has stopped once the call has returned. These are the effects of a delete in the Plugins API, made with `DELETE /v1/organizations/plugins/{plugin_id}`.